**Sign in with your organization** is the option that Claude Desktop's sign-in screen offers once the device is connected to Claude for Government. If the configuration profile sets `disableDeploymentModeChooser` to true, the claude.ai option is hidden; if only claude.ai appears, the configuration did not reach the app. A second check applies to devices that received the profile through a management system: the in-app configuration window should be read-only, with a banner noting that the organization manages the configuration. A window that is still editable means no recognized key arrived, even when the management console reports delivery.